**Where do the savings come from if the expensive model is still involved?**

*My frontier orchestrator in Claude Managed Agents (beta) takes part in the whole run. Doesn't it end up paying for all the web content anyway?*

It doesn't, because of context separation. The orchestrator sends only small delegation messages and receives only distilled reports. Search results and fetched pages, which can run to megabytes, are read in each worker's own session thread and never cross the orchestrator's context, so that reading bills at the worker rate.

The Claude Cookbook orchestrator-pattern notebook (July 2, 2026) reported that its team and a solo frontier agent read about the same amount, with 84-98% of the team's input tokens billed at the worker rate. The authors made those runs before the notebook moved to the `multiagent_20261001` type.